To get "two meetings at once" in a Zoom integration, a developer typically has to run two separate Meeting SDK instances, since in most integrations one client instance is built around a single active session. Separate process or browser contexts, or separate devices, are often required as well. This guidance appears in the meeting-sdk skill of the partner-built Zoom plugin for Claude, on its page about multiple meetings and multiple instances.